Every deployment that Hana sets up through her team's chat assistant turns into an interview. "Which region?" Then "What instance size?" Then "Enable autoscaling?" She is a platform engineer, the setup has dozens of choices that depend on each other, and by the tenth question she has forgotten what she answered to the second.

An MCP App suits configuration with many interdependent options. MCP Apps let a Model Context Protocol (MCP) server return an interactive HTML interface that the host, the application running the chat, renders in the conversation. In place of the back-and-forth, the app presents a form where Hana sees all options at once, with validation and defaults.

To add it, her team gives the deployment tool a `_meta.ui.resourceUri` field pointing to a `ui://` resource that contains the form's HTML page. It renders in hosts that support the MCP Apps extension; support varies by client.